A skill or plugin that a user creates or uploads in Claude Desktop on 3P (third-party mode) can be held until a security scan has run on it. Failing the scan blocks the item, while a verdict of possibly unsafe lets the user have it with a caution. The scan's tokens are counted in that user's usage and token limit, and its success at catching unsafe items varies with the model the organization uses. The boolean that turns scanning on, supported since version 3.1623.0, is `skillScanningEnabled`.